**Remote sessions**, on the Capabilities page under **Organization settings** in claude.ai, is where the **Require trusted devices** setting lives. While the setting is on, a private project that someone creates on a trusted device can start out protected, which for a project in the new projects experience means it is usable only on devices registered as trusted. If the organization turns the setting off afterward, that project remains protected.